October is the anticipated release month for an English version of a Claude marketplace plugin that, according to its listing, can so far be used only in Korean. The plugin is Melon, which lets Claude users browse Melon music charts and get personalized picks. Its listing presents English support as scheduled for later within the year, so the October timing is an expectation given there and not a completed launch.